**My agent loop trims old content blocks to keep the history small. With the Claude API's tool search tool, can I drop the search blocks and resend only the tool Claude found?**

Neither shortcut works with tool search, the server-side tool that loads deferred tool definitions on demand. The follow-up request needs three things:

1. The assistant's content exactly as you received it, with its `server_tool_use` and `tool_search_tool_result` blocks still in place.
2. A user message holding your `tool_result` for the discovered tool's `tool_use` call.
3. The same `tools` array as before, meaning the search tool and every definition marked `defer_loading: true`.

Leave the search call itself unanswered. Its ID looks like `srvtoolu_01ABC123`, the search already ran on Anthropic's servers, and the API rejects a request that contains a `tool_result` for that ID.